Choosing which model answers a Claude API request is done with a string in some quickstart programs and with a constant in others. Code written with the Anthropic Python or TypeScript SDK spells it out with hyphens, as `"claude-opus-5-6"`. In Go and C#, the quickstart refers to a constant that the SDK supplies, where an underscore separates the 5 and the 6. Go code writes `anthropic.ModelClaudeOpus5_6`, and C# code writes `Model.ClaudeOpus5_6`.